A graduate student writing about hunger relief in the Midwest wants to know which organization distributes food on the largest scale in Ohio and how far it reaches. The answer is Mid-Ohio Food Collective, a nonprofit that Anthropic profiled in a customer case study. It is Ohio's largest food bank. Its service area is a 20-county region across central and eastern Ohio, and it reaches people there through more than 500 partner agencies and programs. The student should also note a less visible side of the organization: it makes software. Mid-Ohio Food Collective builds FreshTrak, a platform used at pantries, soup kitchens, shelters and food banks across the country, and the case study describes how its team rebuilt that software with Claude.